**An alert that undercounts lost thinking**

An alert on dropped Claude API `thinking` blocks will fire too rarely if it is keyed to the diagnosis header. A drop that arrives without that header is a drop all the same, and a pipeline reading nothing else misses each such case. No guarantee covers the header: it is unpublished and sent on a best-effort basis. Reliable detection parses the response body, with the beta `thinking-binding-controls-2026-08-01` enabled, and reads `input_transformations`.